**Pydantic's Field in MCP tool definitions**

`Field` is a class from the Pydantic library that the MCP Python SDK uses to describe the arguments of a Model Context Protocol (MCP) tool. It is imported separately from the SDK and assigned to a parameter in the tool function's signature, with the text in `description`. These descriptions help Claude understand what each parameter expects.

```python
from pydantic import Field

def read_document(
    doc_id: str = Field(description="Id of the document to read")
):
    ...
```

In version 1 of the SDK, such a function becomes a tool when it is decorated with `@mcp.tool`.